**Q: I launch Claude Code with `--setting-sources` to limit which settings load. If I send the session to the background, does that limit survive?**

It does on Claude Code v2.1.281 and later. That release made a `--setting-sources` restriction carry over to a session that you background with `←` or `/bg`. It also made the restriction apply to the sessions that you dispatch from agent view, the research-preview screen opened with `claude agents` for managing background sessions.

Older versions dropped the restriction. Before v2.1.281, the spawned session loaded every settings source, regardless of the limit that you had started with. If a backgrounded or dispatched session picks up settings that you meant to exclude, check whether your Claude Code version predates that release.